A team tuning the Claude-powered support bot for a furniture retailer has run eight improvement rounds against a fixed eval. The big problems, returns and delivery windows, were fixed early. Yet single misses on gift cards, assembly videos and fabric swatches keep surviving every round.

This follows from how the `/claude-api hillclimb` loop picks its work. Each round, an analyzer subagent looks for the "single behavior that most often costs the grade." That is a worst-bucket-first search, where a bucket is a group of related failures. A long tail of many small buckets, each costing one or two cases, is never reached that way.

To expose the tail, the team pauses content changes for a round and has a fresh analyzer categorize every remaining train-split failure by root cause, reading each transcript far enough to tell. That categorization shows patterns the per-round analyzer cannot surface.